`aws-external-anthropic:CreateInference` is the AWS IAM action that authorizes `POST /v1/messages` on Claude Platform on AWS. Its scope stops at that route: counting tokens through `POST /v1/messages/count_tokens` depends on a different action, `CountTokens`, even though the two paths share a prefix. CloudTrail records each of them as a Data event, the category it uses for high-volume, data-plane operations.